**Should the stopped exchange stay in my chat history for context?**

I always resend the full transcript to the Claude API. After a safety classifier halted one streamed reply, I figured that keeping the exchange was harmless and maybe even useful.

**Answer:** Take it out. A turn declined by a streaming refusal affects the rest of the conversation: as long as it remains in the history, later requests to the same model continue to come back as refusals. When a Messages API stream ends with `stop_reason` `"refusal"`, do two things. First, swap the partial text on screen for a message, such as a request to rephrase. Second, remove the declined turn from the history before you send the next request.